**What a memory listing can contain**

Listing the memories of a Claude Managed Agents memory store with `GET /v1/memory_stores/{memory_store_id}/memories` does not always yield only memories. When `depth` is `1`, an entry can be a `memory_prefix` marker, typed `BetaManagedAgentsMemoryPrefix`, in place of a `memory`, typed `BetaManagedAgentsMemory`. The beta Memories API describes each entry of the List Memories response with the union type `BetaManagedAgentsMemoryListItem`.